Moving from Claude Haiku 4.5 to any model in the current lineup means a change of thinking mode. The legacy model relies on extended thinking, where a budget is set manually through `budget_tokens`. On Claude Haiku 5.5 the model itself decides how much to think, and on Claude Sonnet 5.6, Claude Opus 5.6 and Claude Fable 5.2 that same mode is always on. Its name is adaptive thinking.